A workflow with several steps may call for more than one set of procedures. Anthropic's approach lets a user combine several packaged capabilities for such a workflow, and Anthropic says that Claude draws on the ones that are needed at the time they are needed, without manual selection. The capabilities that combine in this way are Agent Skills, which are folders holding instructions and resources for Claude.